It is Monday morning at a dental-supply wholesaler, and the overnight review of its order-entry agents' sessions clearly didn't work. The on-call developer's instinct is to bounce the self-hosted Managed Agents server and see whether the problem goes away.

The review in question is risk detection, which checks agent sessions and flags high-risk ones. When it misbehaves, search the server log first and restart only afterward. The command depends on the deployment.

On Docker Compose:

```bash
docker compose logs migrate cma-server
```

On Kubernetes:

```bash
kubectl -n cma-server logs -l anthropic.com/role=server --tail=-1 --prefix
```

In the output, look for lines such as `call failed`, `risk_detection.serve stays off`, or `the database has not applied`, since each one points to a different fix.